**Q: What usually goes wrong with orchestrator-style agent systems?**

Anthropic's "Building Effective AI Agents" guide singles out context management as the key challenge for hierarchical multi-agent systems. The orchestrator, meaning the central agent that delegates to specialists, may find that its context grows too complex for one agent to manage effectively. This creates performance bottlenecks as agents struggle to stay coherent across extended interactions. The guide names three ways the problem shows up: context window overflow, degraded reasoning performance, and coordination failures between agents. It says successful implementations need solid context management strategies, such as context editing and memory tools.